**Q: Our liquid handler exports things like probe number, pod and labware names, and I can't find standard Allotrope terms for any of them. What should I do with those columns?**

Put them in a `custom information document`, which is where vendor-specific fields go when they don't map to standard Allotrope Simple Model (ASM) terms. The field classification guide in the instrument-data-to-allotrope skill (Bio-Research plugin, anthropics/knowledge-work-plugins) has a liquid handler example with fields of this kind. It nests the custom document inside a `device control document` entry and fills it with `probe`, `pod`, `source labware name` and `destination labware name`:

```json
"device control document": [{
  "device type": "liquid handler",
  "custom information document": {
    "probe": "2",
    "pod": "Pod1",
    "source labware name": "Inducer",
    "destination labware name": "GRP1"
  }
}]
```